**We get all kinds of Zoom Video SDK bug reports, from frozen calls to dead microphones. How does the Zoom plugin for Claude group them?**

It uses five categories, which its Video SDK triage intake reference calls symptom buckets. Choosing one is the fourth of the intake's five steps, after platform and UI choice, session basics and auth. The buckets are:

1. Join fails.
2. Video not rendering, or a black self-view.
3. Audio not starting, or audio route changes.
4. Screen share issues.
5. Performance, latency or freezing.

Your frozen calls would go in the fifth bucket, and audio that never starts would go in the third.